# Questions and Answers on the Claude API's Beta Files API

**What can the beta Files API do?**
It offers five operations: Get File Metadata, Delete File, Upload File, Download File and List Files. Together they cover uploading a file, listing files, downloading a file, reading a file's metadata and deleting a file.

**Where do those operations live?**
Every one of the five has a path that begins with `/v1/files`.

**Which request lists files?**
List Files is a `GET` request to the base path itself, with no file ID or other segment added:

```
GET /v1/files
```

**What is `BetaFileScope`?**
It is an object defined by the beta Files API, made up of two fields named `type` and `id`.

**What does the `type` field of `BetaFileScope` contain?**
That field states the type of scope, and the value it takes is `"session"`.

**What does the `id` field of `BetaFileScope` identify?**
It identifies the scoping resource. The field is a string holding that resource's ID, and a session ID is an example of what it contains.